**Q: I work in corp dev. If a target has announced it's selling off a business unit, does the S&P Global tear-sheet skill show what revenue looks like without it? I'd expect so.**

It does. Content Quality Rule 14 of the tear-sheet skill covers companies that have announced a pending divestiture of a segment or business unit. Claude is told to flag the transaction with a footnote or parenthetical in the segment table; the skill's example is "Mobility* — *Pending divestiture, expected mid-2026". For Corp Dev and IB/M&A tear sheets, the rule adds a one-line note below the table showing pro-forma revenue and revenue mix excluding the divested segment. The skill's stated aim is to let the reader evaluate the "go-forward" business without doing the math themselves.